**I already have an Admin API key for our organization. That should be enough to manage service accounts in the Claude API, right?**

No. The beta Service Accounts endpoints of the Claude API do not accept Admin API keys. Any call under `/v1/organizations/service_accounts` has to be authenticated with an OAuth access token carrying the `org:admin` scope. The rule has no exception for read-only calls: listing service accounts, fetching a single one and listing an account's workspaces need the same token as creating, updating, archiving, or adding and removing workspaces. To get a suitable token, run `ant auth login --scope org:admin` or use a workload identity federation rule.